`BetaFallbackState` gives client-side fallback (beta) a per-conversation memory in the Claude Python SDK. After the middleware retries a refusal, the object stores the model that took over, and subsequent turns bypass the model that declined. Two rules apply: create a separate state for each conversation, and apply that state to every request belonging to it.

```python
from anthropic import Anthropic, BetaFallbackState, BetaRefusalFallbackMiddleware

client = Anthropic(
    middleware=[BetaRefusalFallbackMiddleware([{"model": "claude-opus-4-8"}])],
)
state = BetaFallbackState()  # one per conversation

with state:
    response = client.beta.messages.create(
        model="claude-opus-5-5",
        max_tokens=1024,
        messages=[{"role": "user", "content": "How does SQL injection happen?"}],
    )
```